**`pending` status of an MCP server in the init message**

In the Claude Agent SDK, `pending` is the status that the init message shows for a Model Context Protocol (MCP) server still connecting when the first turn starts. Servers begin connecting at session start, and the first turn waits for some of them so that Claude can use their tools right away. A `pending` server keeps connecting in the background, and Claude can use its tools once the connection is made.